**Watching, changing, or taking over an event in Claude Code**

There are three things a mod can do with an event in Claude Code: observe it, rewrite it, or answer it itself. All three are possible because the mod's handler is placed after the event occurs and before Claude Code's own response to it. That handler is called a hook. Which of the three happens depends on how the hook treats its `next` argument, the next handler for the event: the hook passes the event along as it is, passes along an altered copy, or never calls `next` at all.